**Pipeline reviews in Claude Cowork**

A pipeline review is the weekly look a sales team takes at its open opportunities, often shortened to "opps." Claude Academy describes a version of this workflow for Claude Cowork, listed as a 10-minute Sales use case. Cowork scores every open opportunity, marks the deals that are at risk along with the reason for each, and writes a review document for the weekly pipeline meeting.

The suggested starting point is the Sales plugin for Claude Cowork. This plugin covers a wide stretch of sales work: prospecting, crafting outreach, building deal strategy, preparing for calls, managing a pipeline and writing personalized messages. It comes with skills, which are invoked by a slash name. It includes `/pipeline-review` along with other forecast-hygiene skills, already structured to score opportunities and call out risk.

The `/pipeline-review` skill analyzes the health of a pipeline. It does three things: it prioritizes deals, it flags risks, and it produces an action plan for the week.

The plugin is a convenience rather than a requirement. In some organizations an admin manages plugins, and the Sales plugin may not be available yet. A seller in that position can skip the plugin step and give Cowork a plain-language prompt that asks for the scoring, the at-risk flags and the review document. That prompt works without the plugin installed.